The doubled `error` in `result.result.error.error` is not a typo. In the Anthropic Python SDK, this path reaches the API error of a request that failed in the Message Batches API, the Claude API feature for processing Messages API requests asynchronously. Checking its `type` comes next: `"invalid_request_error"` means validation failed, and the request has to be corrected before another attempt.

```python
for result in client.messages.batches.results(message_batch.id):
    if result.result.type == "errored":
        api_error = result.result.error.error
        if api_error.type == "invalid_request_error":
            print(f"[{result.custom_id}] Validation error - fix request and retry")
```